Retired keys keep their place in Anthropic's published key fingerprints table for the Access Transparency log (beta). The table, kept outside the Compliance API, holds the fingerprint of every key that signs checkpoints, which are the log's signed commitments to its entries. When a key goes out of service, its row is not removed. It stays listed together with its service dates.